On the night shift at a hotel group's support desk, Amara has to follow each request from start to finish: see what is waiting, open one, record a new one phoned in by a front desk, correct details, and then close it or send it higher. Her desk keeps these requests as tickets in Risotto, and she asks which of those steps she can do from Claude.

The Risotto plugin in the Claude marketplace provides six ticket tools. `list_tickets` and `get_ticket` cover seeing the queue and opening a single ticket. `create_ticket` and `update_ticket` cover recording a request and changing it. `resolve_ticket` and `escalate_ticket` cover closing it or sending it higher. Two more tools handle the conversation on a ticket: `list_ticket_comments` for reading comments and `add_comment` for writing one. With these eight tools Amara can carry out every step on her list through the plugin.